**Can `send_email` start early too?**

*A developer extending an existing optimization:* My Claude API agent already launches its `read_calendar` tool mid-stream, as soon as that call's `content_block_stop` event arrives. It works well. I'd like to do the same for `send_email`. Any reason not to?

*Answer:* Yes, leave `send_email` where it is. The normal rule is to check a response's stop reason before running any tool. A mid-stream launch knowingly breaks that rule, because the stop reason isn't known yet, and this is why the technique is restricted to read-only tools. If the response ends with anything other than `tool_use`, you must discard the early result. A calendar read can be discarded; a sent email can't. Tools that change something should wait until the response has finished and you have checked its stop reason.